Ratings and written comments left on a Smart Report (an aggregate analysis of an organization's usage) do not appear in the feedback event of the Claude compliance activity feed. That event notes only which report was rated. It covers feedback from organization admins, from members the report was shared with, and from the delegate who ran it, a member permitted to run reports on a limited scope. To list these events, filter `GET /v1/compliance/activities` with `activity_types[]` set to `claude_insights_report_feedback_submitted`.